**Q: New to this. The Claude for M365 setup wizard stopped and asked me to install Node.js. I'm only connecting the add-in to Bedrock, so why would I need it? Did I do something wrong?**

A: You did nothing wrong, and the prompt is expected. The Amazon Bedrock and Google Cloud Vertex AI paths of the `claude-for-msft-365-install` plugin require Node.js to generate and validate the add-in manifest. The wizard you start with `/claude-for-msft-365-install:setup` checks whether Node.js is present and prompts you to install it if it is missing. Install it as prompted so manifest generation and validation can run. Colleagues deploying the Office add-in on the Vertex AI path face the same requirement and the same check.